**Briefing: Anthropic and Andela's webinar on scheduled tasks**

Anthropic scheduled a webinar titled "Scheduled tasks: hand Claude the work you repeat every week" for Dec 22, 2026, from 10:00 to 11:00 AM PT. It was planned with Anthropic's partner Andela as a 60-minute live session, with live Q&A to follow. The featured speakers were listed as Cory Hymel, Head of Research at Andela, and Ethan Abrams of Customer Success at Anthropic.

**Subject.** A scheduled task is recurring work that Claude runs on a schedule. Anthropic's page for the event makes its case from a common failure: weekly updates get skipped and urgent emails get missed when they depend on someone remembering. According to the page, scheduled tasks handle that work while the user is away.

**Demonstrations.** The program includes tasks built live, and three demos show the feature on real kinds of work:

- a weekly digest
- an inbox watch that flags urgent requests
- a morning brief that learns from the user's replies

All of the data used in these demos is fictional.

**Takeaways.** Attendees leave with two things to use afterward. One is a set of ready-made prompts, and the other is a one-week challenge to schedule their first task. The event page also says that participants will leave knowing how to write their first scheduled task.